Dozens of teams at a telecom company send prompts through one internal gateway. The gateway should reject an oversized input or an excessive output length before forwarding the request to Claude, yet its limits come from a wiki page that someone updates when they remember.

The Models API can supply those values directly. On March 18, 2026, Anthropic added model capability fields to both of these calls:

```
GET /v1/models
GET /v1/models/{model_id}
```

The first lists models, and the second retrieves one model by ID. From that date, each returned `max_input_tokens`, `max_tokens` and a `capabilities` object, so that code could discover what each model supported.

The gateway can call the list endpoint to load limits for its validation rules, compare inputs with `max_input_tokens` and requested output with `max_tokens`, and read `capabilities` for supported features.